**Q: My token can already list my Zoom cloud recordings through the MCP server, so I assumed it could fetch a recording's content too. Isn't it one permission for both?**

It is not. The Zoom MCP server requires a different scope for each of the two tools. Listing recordings with `recordings_list` requires `cloud_recording:read:list_user_recordings`, while retrieving one with `get_recording_resource` requires `cloud_recording:read:content`.

Both are given as server-required scopes in the troubleshooting guide of the Zoom plugin for Claude. Successful listing shows that your token has the first scope and tells you nothing about the second. When `get_recording_resource` fails on scope, check whether the token includes `cloud_recording:read:content`; when `recordings_list` is the one failing, check for `cloud_recording:read:list_user_recordings`.